`client.beta().messages().batches()` is the Claude Java SDK path for Message Batches that need a beta feature. Message Batches are groups of Messages API requests processed asynchronously by the Batches API, and the standard path for them is `client.messages().batches()`. When a batch depends on a beta, the beta path takes the place of the standard one; the difference in the call chain is the added `beta()` step after `client`.

```java
client.messages().batches()         // standard batches
client.beta().messages().batches()  // batches that need a beta feature
```